**`cma-environment`: checking the expiry and storing a new key**

`cma-environment` is the Secret where the self-hosted Claude Managed Agents Helm charts keep the environment key that they created. Describe it to see when the key expires:

```bash
kubectl -n cma describe secret cma-environment
```

The Secret receives a new key when the server chart is upgraded and the current key expires within 60 days. Run the upgrade from the top directory of the installed release's archive:

```bash
helm upgrade cma-server kubernetes/server/chart --namespace cma-server -f cma-server-values.yaml --wait
```

No other mechanism renews this key. Restart the dispatcher afterward so that it reads the new one.